**Q: I've handled plenty of takedowns and always thought §512(f) was only a risk for the party sending the takedown. Does a counter-notice sender face it too?**

It does, according to the takedown skill in Anthropic's claude-for-legal ip-legal plugin. The warning it displays before delivering a DMCA counter-notice says: "The perjury statement is real. §512(f) liability runs in both directions — senders and counter-senders." Someone who sends a takedown notice is exposed, and so is someone who answers with a counter-notice. The sworn statement in question is the §512(g)(3) declaration of a good faith belief that the material was removed or disabled through mistake or misidentification, which the subscriber makes under penalty of perjury.